# Worked example: finding the lowest Anthropic C# SDK version for a data-analysis app

A developer is building a .NET application that uploads spreadsheets, has Claude analyze them with code execution, and hands longer jobs to Claude Managed Agents. Which release of the Anthropic C# SDK is the earliest to cover every requirement?

**Step 1: map each requirement to the release that added it.**

| Requirement | Version | Date |
|---|---|---|
| Multipart form data and `EnvironmentUrl` | 12.1.0 | 2026-01-06 |
| Upload endpoint and streaming aggregators | 12.5.0 | 2026-02-12 |
| Top-level cache control (automatic caching) | 12.8.0 | 2026-02-19 |
| Claude Managed Agents | 12.13.0 | 2026-04-08 |
| Managed Agents Memory (public beta) | 12.17.0 | 2026-04-23 |
| `WithCacheControl` extension for Microsoft.Extensions.AI | 12.17.0 | 2026-04-23 |
| Multiagents, outcomes, webhooks, vault validation | 12.20.0 | 2026-05-06 |
| Cache diagnostics (beta) | 12.21.0 | 2026-05-13 |
| First class handler support | 12.25.0 | 2026-06-05 |
| `code_execution_20260120` tool | 12.30.0 | 2026-06-18 |

**Step 2: compare versions numerically.** The minor number 30 is larger than 5 or 8, so 12.30.0 is newer than 12.5.0 and 12.8.0, even though a text sort would place it before them.

**Step 3: read off the answer.** The `code_execution_20260120` tool sets the minimum at 12.30.0.

**Variation.** Suppose the developer drops that tool. Handler support becomes the newest requirement and the minimum falls to 12.25.0. Removing handlers as well leaves cache diagnostics at 12.21.0. Without that beta, the Managed Agents webhooks from 12.20.0 decide the version.